**`ZoomVideoSDK.WPF` project files**

`ZoomVideoSDK.WPF` is the C# WPF app in the Zoom Video SDK Windows .NET quickstart sample. The Zoom plugin's UI Integration Guide for Zoom Video SDK Windows, in Anthropic's knowledge-work-plugins repository, lists four files for it:

- `ZoomSDKInterop.cs` is the WPF-specific interop layer, which works with `BitmapSource`, the image type that WPF uses for video frames.
- `MainWindow.xaml` is the XAML layout.
- `MainWindow.xaml.cs` is the code-behind, which uses the `Dispatcher`, WPF's mechanism for UI threading.
- `App.xaml` is the application entry.